The Compute Engine default service account is the wrong identity for Workload Identity Federation (WIF) to the Claude API. WIF exchanges a Google-signed identity token for a short-lived Claude API access token, and that token represents whichever service account is attached to the workload. The prerequisite is a user-managed Google service account, for example `inference-worker@my-project.iam.gserviceaccount.com`, attached to the workload on Cloud Run, Cloud Functions, App Engine, Compute Engine or Google Kubernetes Engine (GKE).